**Q: Two of our work orders show identical hours per piece, down to the hundredth. My gut says that's suspicious rather than consistent performance. Does data-consolidate see it the same way?**

Yes. The data-consolidate skill in the Claude for Manufacturing plugin, which joins plant exports and ERP data into one dataset, says that two work orders agreeing to the hundredth of an hour per piece is "the backflush check, not a good week." The match triggers that check on the actuals.

The skill tells Claude to flag those rows `probable_standard` and show why. In the data quality report, each `probable_standard` row appears with the arithmetic that set the flag, and the number of flagged actuals rows is counted in code.